Tier 4, labelled "stop", is the class of preserved-thinking breaks on the Claude API for which no workaround exists. It includes prefix surgery done to save cost (snipping, pruning old tool results, removing content after a cache breakpoint), a missing predecessor, and an unrecorded strip-and-retry. On models such as Claude Fable 5.1, where `thinking` blocks must match the conversation before them, the only remedy is to stop doing these things. One exception stands: a secret, personal data or injected text should still be removed.